**A letter to a new teammate about custom tools in Claude Managed Agents**

Welcome aboard. You will maintain the tools that our publishing agent calls, so here is how they work.

Anthropic does not run a custom tool; our application does. The session sends an `agent.custom_tool_use` event holding the inputs. We inspect its `evaluated_permission`, execute the call if it is permitted, and reply with `user.custom_tool_result`. When every blocking call has been resolved, the session carries on. Async tools differ in that the session can remain `running` while calls are open.

You will soon add a tool and pick its `permission_policy`. Our client honors `evaluated_permission` before it runs anything, which makes `auto` suitable for a new tool such as `save_draft`. Choose `always_ask` in three situations: a person has to approve, we cannot undo the effects, or end-user text relayed to the agent should not by itself set the tool off. Our `send_newsletter` tool is `always_ask` because a sent email cannot be recalled.

The obvious way to handle an approval is to send `user.tool_confirmation`, run the tool, and send the result. A client that does no more than this will still send the newsletter when an interrupt closed the call while an editor was approving it. Please do not treat HTTP 200 on the confirmation as evidence that the call is open, because a closed call returns 200 as well. The difference appears on the stream: the server echoes our `allow` for an open call and stays silent for a closed one. Real users depend on our client, so it runs the tool only after that echo.